The dated watch list in the inventory-planner skill of Anthropic's small-business plugin holds items with zero sales velocity for which the owner has named a season, keeping them off the slow-mover list. An entry records the item, the owner's season start date and a decide-by date equal to the season start minus the lead time. The owner must name the season, which is never inferred from a quiet month or from what the item sounds like, and every entry must carry a date. If the decide-by date arrives with still no sales history, Claude is to ask and not size an order from a season that has not started.